**Q: Am I right that rfq-to-quote keeps the internal costing separate from what the customer sees?**

You are. Step 11 of the `rfq-to-quote` skill in Claude for Manufacturing produces two delimited documents, as the `quote-build` skill emits them:

```
=== CUSTOMER QUOTE — SENDABLE ===
=== END ===

=== INTERNAL COST SHEET — NOT FOR CUSTOMER ===
=== END ===
```

Each document's content sits between its opening line and the closing `=== END ===`. The outbound check is run on the first of the two, the customer quote. Step 11 is also where Gate 4, the last of the chain's four approval gates, falls: the estimator reviews the quote and releases it.